Session transcripts that remain until you delete them are the reason one Claude Platform product sits outside Legacy ZDR, the legacy zero data retention arrangement from Anthropic. That product is Claude Managed Agents, which is stateful. Who holds the transcripts changes in the self-hosted form, where storing them is your job, and so self-hosted Claude Managed Agents is the exception to this exclusion.